Sofia is prototyping at a hackathon and keeps her whole MCP server in one JavaScript file. She wants a small interactive panel in Claude, and she has no time to set up build tooling for the code that talks to the host.

The panel is an MCP App, and the MCP Apps SDK ships a browser client named `App` that the panel's HTML can load as a prebuilt bundle from a CDN:

```html
<script type="module">
  import { App } from "https://unpkg.com/@modelcontextprotocol/ext-apps@1.7.5/dist/src/app-with-deps.js";
  const app = new App({ name: "Dice View", version: "1.0.0" });
</script>
```

The version in the URL has to match the installed `@modelcontextprotocol/ext-apps` version, so she updates both together. The sandboxed frame blocks this import unless the resource's content entry lists `https://unpkg.com` in `_meta.ui.csp.resourceDomains`. For production, she would serve the script from her own origin or bundle it into the HTML, listing only that origin.